**Is it safe to retry an archive call on a federation issuer?**

*My cleanup script timed out partway through archiving some federation issuers (the external OIDC providers our org trusts for workload identity federation). If I rerun the whole thing, will the already archived ones error out or get new timestamps?*

Rerunning is safe. In the Claude API's beta organization endpoints, `POST /v1/organizations/federation_issuers/{federation_issuer_id}/archive` is idempotent. Calling it on an issuer that is already archived returns that issuer with its original `archived_at` value, so the timestamp still shows the first archival. An issuer that isn't archived yet can still be rejected with HTTP 400 if a live (non-archived) federation rule references it.